**Adding a divider and a model label to a streamed reply**

Say a developer wants a visible divider in a streamed reply at the spot where one model stopped and another continued, plus a label naming the model behind the answer. Both are possible on the Claude API: the application can mark where the takeover occurred and can work out which model answered. These abilities apply when a response is streamed with server-side fallback, and Claude Platform demonstrates them in "Streaming a response with server-side fallback."